**New to writing Claude Code plugins. My MCP server config points at the absolute path of `server.js` on my laptop. Is that going to work for other people?**

Don't rely on it, because you can't know where the plugin will be installed. Use Claude Code's path variables in place of fixed paths:

- `${CLAUDE_PLUGIN_ROOT}` is the plugin's install directory, for files you ship.
- `${CLAUDE_PLUGIN_DATA}` is a directory that survives updates, for dependencies and caches.
- `${CLAUDE_PROJECT_DIR}` is usually the directory where the session started.

A server entry in `.claude-plugin/plugin.json` then locates its script this way:

```json
"mcpServers": {
  "telegram": {
    "command": "node",
    "args": ["${CLAUDE_PLUGIN_ROOT}/server.js"]
  }
}
```